**Worked example: sorting the 24 Zoho CRM MCP tools by verb**

*Problem.* The Zoho CRM MCP server listed in the Claude marketplace offers 24 tools, meaning named operations, for organization, module, field, layout, user, record and note work in Zoho CRM. Group the tools by the verb that opens each name, and confirm the total.

*Step 1: Get.* Six names concern the organization, modules, fields and layouts: Get_Organization, Get_Modules, Get_Module, Get_Fields, Get_Layouts and Get_Layout. Users add Get_Users and Get_User, and records add Get_Records and Get_Record. The subtotal is 10.

*Step 2: Create.* Three kinds of object have a creation tool. The names are Create_Records, Create_Field and Create_Notes, which brings the running count to 13.

*Step 3: Update.* Records contribute Update_Record and Update_Records, notes contribute Update_Notes, and users contribute Update_Users and Update_User. These five raise the count to 18.

*Step 4: Delete.* Delete_Record and Delete_Records apply to records, and Delete_Notes applies to notes. With these three, the count reaches 21.

*Step 5: verbs used once.* Upsert_Records, Search_Records and executeCOQLQuery each open with a verb that no other tool uses. Adding them gives 24.

*Check by object.* The organization, module, field and layout tools number seven, namely the six from the start of Step 1 plus Create_Field. Six tools change records: Create_Records, Update_Record, Update_Records, Upsert_Records, Delete_Record and Delete_Records. Four find or read records, three handle notes and four handle users. The sum 7 + 6 + 4 + 3 + 4 is again 24.